**Skill Campfire: setup and compatibility**

Skill Campfire, the Claude marketplace plugin that casts installed Cowork skills as characters around a virtual campfire, requires no configuration according to its listing. The listing states the claim in one line: "Zero config — works with any skill set." By that account, the plugin is not tied to a particular collection of skills.